**Q: I thought extended thinking in Claude was really just a math feature. Does it help with anything else?**

Solving mathematical problems is only one of its typical uses. Claude's extended thinking, which lets Claude explore multiple angles before it reaches a conclusion, is also well suited to debugging code and analyzing philosophical concepts.

Two sample prompts show the range. A programmer might ask Claude to "optimize this algorithm for better performance," while someone studying ethics might write "analyze the bioethics of organ donation from multiple perspectives." Both are complex reasoning tasks that don't need recent information from the web, and that is the kind of work where extended thinking does best.